A progress indicator that turns on only when a Claude Managed Agents session moves from `idle` to `running` never receives its start signal from a session that was given events at creation. Such a session skips `idle` and is created directly in `running`, with the agent loop already under way, so code waiting for that change waits forever. The fix is to inspect `status` on the create response. What triggers this behavior is passing at least one event in `initial_events`.